For deal sourcing work that involves discovering companies, integrating with a customer relationship management (CRM) system, and reaching out to founders, the Claude marketplace on claude.com lists a plugin that packages these as private equity workflow tools. The plugin is named Private Equity, and its marketplace page carries an "Add to Claude" link.